A retired analyst half remembers that a similar inequality was proved in an old paper, and he wonders whether a worker might simply be asked to reproduce that proof. The Escalation rule of `/math-proof:siege`, which applies from round ESC_ROUND on while the goal lacks a complete proof or refutation, tells the judge not to spend a query that way. A query should not ask a worker to recall or reconstruct a proof from the literature, whether of the [GOAL] claim or of anything else. The skill's reason is that the workers have no library to consult, so such a task gives them nothing to reason with. The math-proof plugin also switches Claude Code's web tools off for its run. Using the literature inside an argument is treated differently: a worker attacking a statement may invoke known theorems.